**Why is `parent_tool_use_id` empty on every stream event, even when subagents run?**

*I wanted to label live tokens by which subagent produced them in my Claude Agent SDK app.*

Stream events can't support that. With partial messages enabled, the Claude Agent SDK emits stream events for the main session only, and token-level deltas from subagents aren't forwarded. For that wrapper, `parent_tool_use_id` is always `None` on the Python `StreamEvent` and always `null` on the TypeScript `SDKPartialAssistantMessage`. To work out which output came from a subagent, look at the complete messages instead of the stream events, because complete messages do carry `parent_tool_use_id`. Your live token display will therefore reflect only the main session.